**One accumulator class for everything, right? Beta or not, a Claude stream in Java goes into `MessageAccumulator`?**

No, the Anthropic Java SDK has two. An accumulator is the helper that assembles the final message (content, tool calls, stop reason and usage) out of streaming events, and the one you pick depends on which client path opened the stream:

- A stream from `client.messages()` goes into `MessageAccumulator`.
- A stream from `client.beta().messages()` goes into `BetaMessageAccumulator`.

If a codebase has some calls on the beta path and some on the regular path, it will use both classes, each matched to its own calls. On either path, let the accumulator build the message rather than joining the deltas yourself.